A two-person team runs a knitting-pattern explainer. One partner plans to file a capacity request this morning for one model, and the other wants to file a second after lunch for another model.

They should combine the two. On Claude Platform on AWS, the **Request higher limits** form in the Claude Console accepts one request per organization every 24 hours, and **Which models?** lets them choose all the models that need higher limits. Every field has to be filled in before clicking **Send request**, although rough estimates are acceptable for the numbers. Anthropic support then reviews the request and answers by email. The reply goes to the address in **Contact email**, which takes just one address, so the partners need to decide whose inbox should receive it.